**A conversation about which machine does the work in Claude Managed Agents**

*Ines:* My agent uses the prebuilt toolset, `agent_toolset_20260401`. When it calls `read` on a PDF, whose machine opens the file?

*Tomas:* That depends on the environment type. In a `cloud` environment, Anthropic runs the file and bash tools on the session's container. With `self_hosted`, your worker has to supply those tools and run them.

*Ines:* What does each of the file tools do?

*Tomas:* `read` opens a file from the local filesystem, and it handles text, images, PDFs and Jupyter notebooks. `write` puts a file on the local filesystem. `edit` changes a file through string replacement.

*Ines:* And if the agent has to find the file first?

*Tomas:* `glob` matches files quickly by glob pattern, and `grep` searches text with regex patterns. For commands there is `bash`, which executes them in a shell session.

*Ines:* The toolset also has `web_search` and `web_fetch`. If I go self-hosted, does my worker take those over too?

*Tomas:* No, those two are the exception. They execute on Anthropic's servers in both environment types, so a self-hosted worker never runs them.

*Ines:* Then switching from `cloud` to `self_hosted` moves the file and shell work to me and leaves the web work where it was.

*Tomas:* Right. The file and bash tools follow the environment type, and the web tools stay with Anthropic either way.